An advertising agency is designing an automated reviewer that works through a campaign folder, looks at each banner mockup, and comments on layout and copy. The team has settled on Claude Managed Agents for the agent sessions and must now pick a platform where the agent can take pictures as input.

Vision, Claude's ability to interpret images, is always on in Managed Agents, and it is available there for all models on four platforms:

1. Claude API
2. Claude Platform on AWS
3. Claude Models on Google Cloud (Anthropic managed)
4. Amazon Bedrock

The fourth has a condition: Managed Agents on Amazon Bedrock accepts base64 sources only, so each mockup must be sent as base64-encoded data rather than as a URL or a Files API `file_id`. The first three carry no such note. Whichever platform is chosen, the reviewer can only comment on the banners, because Claude cannot generate or edit images.